Point a recycling app at an item description and Claude returns two things: a bin (paper, glass, plastic or landfill) and a friendly tip on reusing it. The developer compares both fields with stored answers character by character. Bin results look sensible, while almost every tip fails.

A programmatic check, meaning grading by code, is deterministic and free. It fits constrained outputs: a number, a label from a closed set, structured data or a pass/fail result. Its forms include exact match, contains-substring, JSON validated against a schema, a classification label from a fixed set, code that compiles and a test that passes. The bin is a fixed-set label, so the check measures the answer itself.

The tip is free-form prose with many valid phrasings, where such a check is brittle. A model judge should grade that field instead.